A policy author on Claude Platform on AWS who denies `aws-external-anthropic:Delete*` to protect agents has not stopped anyone from archiving them through `POST /v1/agents/{id}/archive`. Archiving is what agents support; hard delete is unavailable for them. Full write protection under `/v1/agents` needs IAM denies on agent creation (`POST /v1/agents`, action `CreateAgent`), on agent updates (`POST /v1/agents/{id}`, action `UpdateAgent`) and on the archive route, whose action is `ArchiveAgent`.